External Storage requests in the Admin API concern Anthropic's record of your bucket for Enterprise Frontier Safeguards (beta) customer-owned storage. On these requests the `ant` CLI and the Anthropic SDKs, such as Python, TypeScript, and C#, supply three things on your behalf: your credential, the `anthropic-version` header, and `anthropic-beta: efs-2026-10-01`. The automatic beta header stops there. Workspace requests that set `inference_data_privacy` go out without it unless you pass `efs-2026-10-01` yourself.